**The 400 error that names `defer_loading`**

A 400 error from the Claude API that mentions `defer_loading` can come from a request in which every declared tool is deferred. A deferred tool has `defer_loading: true` and stays out of Claude's context until a message or tool search result refers to it. The request has to declare at least one tool that isn't deferred. In this `tools` value, `run_tests` fills that role:

```json
[
  {
    "name": "run_tests",
    "description": "Run the tests in a path.",
    "input_schema": {
      "type": "object",
      "properties": { "path": { "type": "string" } },
      "required": ["path"]
    }
  },
  {
    "name": "get_weather",
    "description": "Get the current weather in a city.",
    "input_schema": {
      "type": "object",
      "properties": { "city": { "type": "string" } },
      "required": ["city"]
    },
    "defer_loading": true
  }
]
```